Priyanka maintains a build pipeline and had grown used to Claude Code running shell commands inside its sandbox without stopping to check with her. After updating, she found it asking before commands it used to run straight away.

Claude Code 2.1.325 changed sandboxed Bash commands to follow the normal permission flow by default, so running inside the sandbox no longer skips the prompt on its own. To keep them running without prompts, she sets `sandbox.autoAllowBashIfSandboxed` to true:

```json
{
  "sandbox": {
    "autoAllowBashIfSandboxed": true
  }
}
```

At her company the sandbox is turned on through managed settings, which adds a condition. In that case `sandbox.autoAllowBashIfSandboxed: true` has to be set in the highest-ranking managed source for commands to keep running without prompts.